**How `best_effort` treats a token that can't be redeemed**

`best_effort` tells Claude's fallback credit beta to answer a retry even when the refusal's credit token doesn't apply. If a token check fails, or if redemption is unavailable, the retry is served and billed at the normal price. Two cases need care. When the token must continue the refused response and the retry doesn't, the request is served, so server tools run and are billed again. When the retry does continue the response and its token fails, models that reject prefill return a 400 error.